Priya maintains a research assistant for a university library. She is writing the display code for incomplete pieces of a reply and has to tell answer text apart from thinking, and to know which of the two can carry citations.

The Claude beta Messages API gives these two cases different shapes. A `BetaIncompleteTextBlock` has `type: "incomplete_text"`, a `text` string, and `citations`, which is either an array of `BetaTextCitation` or null. A `BetaIncompleteThinkingBlock` has `type: "incomplete_thinking"` and a `thinking` string.

```json
{"type": "incomplete_text", "text": "The three main findings", "citations": null}
```

```json
{"type": "incomplete_thinking", "thinking": "First compare the two papers"}
```

Priya checks `type` first. For `incomplete_text` she reads `text` and handles `citations` being null before looping over it. For `incomplete_thinking` she reads `thinking`; that block lists no `citations` field.